**Our team prefers JSON. Does `ant apply` force Markdown for agents and YAML for everything else?**

It doesn't. With `ant apply` (`ant` CLI 1.30.0 or later), any Claude API resource except a skill can be written as YAML, JSON, or Markdown. A skill is always a directory with a `SKILL.md` at its root.

When you do pick Markdown, the frontmatter is the request body and the prose fills that kind's text field:

- For an agent, the prose becomes `system`.
- For an environment or memory store, it becomes `description`.
- For a deployment, it becomes the first message.

Vaults (CLI 1.34.0 or later) are the exception: they have no text field, so a vault's Markdown file must have no prose or it is refused.